Site owners and SEOs who want help with Google Search Console inside Claude can find a plugin built for that work in the Claude marketplace. It packages Search Console skills for exactly those two groups, people who run a website and people who do search engine optimization. The plugin comes from PaidSync.ai and is listed under the name Google Search Console by PaidSync.ai.